**How do agents pass files to each other in a Claude Managed Agents multiagent session?**

*I want one agent to hand work to others. Does each helper get its own sandbox, so that I have to copy files between them?*

No copying is needed. In a Claude Managed Agents (beta) multiagent session, one agent acts as the coordinator and delegates work to other agents inside that single session. Every agent in the session uses the same container and the same filesystem, so a file in that container is common to the coordinator and its subagents.

What stays separate is the conversation: each agent runs in its own thread, a context-isolated event stream. Storage is shared across the session, while context belongs to each agent.